A recruiter's carefully written interview-scorecard instructions rarely kick in when he asks Claude for a scorecard. The summary line at the top of his file reads only "Helps with hiring."

That line is the description field of his custom skill, required metadata at the start of skill.md. Claude uses the description to decide when to invoke the skill, so it should be clear and specific about when the skill applies. It can run to 1,024 characters. He rewrites it:

```
description: Create interview scorecards for engineering candidates, including rating criteria and a hiring recommendation. Use when asked for a scorecard or interview debrief.
```

The new version states both what the skill does and when to use it. Skills are available on Free, Pro, Max, Ultra, Team and Enterprise plans and require code execution to be enabled.